**Two roles, one pattern: comparing the EFS transcripts and review roles**

The CloudFormation template for a customer-held S3 bucket in Enterprise Frontier Safeguards (EFS) builds its transcripts role and its review role alike. Each accepts three source identities (labels that name a session's job), and each reserves one of them for removal.

| | Transcripts role | Review role |
|---|---|---|
| Name | `anthropic-efs-${RoleDigest}-transcripts` | `anthropic-efs-${RoleDigest}-review` |
| Trusted Anthropic roles | `anthropic-storage-broker-*` | `anthropic-review-broker-*` |
| Removal identity | `anthropic-efs-transcripts-removal` | `anthropic-efs-review-removal` |
| Who may use it | `anthropic-storage-broker-transcripts` | `anthropic-review-broker-cases`, `anthropic-review-broker-aws` |

**What they share.** The caller must be in AWS account `804820989669`, and its `aws:PrincipalOrgID` must be Anthropic's AWS organization. An `ArnNotLike` test on `role/*/*` rules out any role under a path. The last row of the table comes from a Deny statement, `OnlyNamedRolesMayRemove`, present in both trust policies. It blocks `sts:AssumeRole` with the removal identity for every principal other than those named.

**How the transcripts role divides its work.** S3 permissions depend on `aws:SourceIdentity`. The identity `anthropic-efs-transcripts` writes under `transcripts/*`. The removal identity lists versions there and deletes them permanently. The third, `anthropic-efs-transcripts-check`, writes, lists and removes its probe and is confined to `transcripts/test-setup/*`. Deletion on this role is therefore not exclusive to the removal identity, since the check identity can delete within its probe prefix.

**How the review role differs.** Here `s3:DeleteObjectVersion` belongs to `anthropic-efs-review-removal` alone, and it reaches only `review-cases/*`, `review-summaries/*` and `review-notices/*`. That identity has one other S3 action, `s3:ListBucketVersions`, on the same three prefixes.